An application that streams Claude API responses can still find out what context editing cleared from its prompt. Context editing is in beta, requires the `context-management-2025-06-27` header, and reports its work in an array named `context_management.applied_edits`. A non-streaming response includes that array on the message object. In a stream, the place to read it is the final `message_delta` event. An excerpt of such an event after tool result clearing:

```json
{
  "type": "message_delta",
  "context_management": {
    "applied_edits": [
      {"type": "clear_tool_uses_20250919", "cleared_tool_uses": 8, "cleared_input_tokens": 50000}
    ]
  }
}
```